**Percentages aside, what has Vega actually done for specific customers? I'm especially curious whether anyone uses it to watch AI coding agents.**

Someone does. The Claude case study on Vega says a Fortune 500 technology manufacturer brought Vega in to monitor a large-scale Claude Code deployment for risks specific to AI agents, such as prompt-based privilege escalation and unauthorized MCP installations. It gives two other examples. At a leading cybersecurity company, Vega uncovered a live malware infection that signature-based tools had missed entirely. An investment banking firm ran a proof of value and decided to replace its legacy SIEM (security information and event management platform) with Vega's platform.